**Paying for speed while keeping the model**

Latency tradeoffs on the Claude API exchange dollars, capability or answers for seconds. A developer who wants quicker output without giving up capability can keep the current model and accept a higher price. Because only money is traded, this option is the first tradeoff to try. It is called fast mode, and a request selects it through the `speed` field.